A junior developer at a nonprofit has written code to pull the recap of a finished board meeting from Zoom, but she runs into permission trouble. Her own Zoom account is an ordinary user account.

The Zoom plugin's AI Companion Integration guide, in Anthropic's `knowledge-work-plugins` repository, warns about this for the meeting summary endpoint, `GET /v2/meetings/{meetingUUID}/meeting_summary`, which returns Zoom AI Companion summaries. An admin role is required, and standard users may not have access. That is a likely explanation for what she is seeing.

The guide's remedy is to make the app admin-managed, which it says resolves permission issues. It also lists a Server-to-Server OAuth app with admin scopes among the endpoint's prerequisites, so she should confirm the app type and scopes with whoever administers the organization's Zoom account.